Three teams at Tomás's company share one Slack workspace, and he doesn't want to explain the payments team's oncall habits again in every new outage channel. The claude-tag-oncall plugin for @Claude handles this with a single setup per team. Tomás posts "@Claude set up oncall" (or "@Claude get ready for incidents") in the payments team's public monitoring channel, where its alerts land. That runs the `oncall-init` skill, which writes the team's section of the oncall memory, a set of notes shared across the workspace. The other two teams do the same from their own monitoring channels, and the runs add up in one oncall memory without overwriting one another. Short-lived incident channels pick that memory up through the `incident-init` skill, so Tomás does not re-run setup when an outage starts.